Owen's logs for a sports club's booking assistant show two kinds of trouble. Some questions about court times trigger the membership tool or several tools at once. Other calls reach the right tool with "next Friday" where his code expects `2026-10-09`.

In tool use with the Claude Messages API, each symptom maps to a part of the tool definition, the JSON that describes a tool to Claude.

When Claude calls the wrong tool, or more tools than the question needs, Owen changes the `description`. He says what each tool does and when to use it, and he combines tools that overlap.

When Claude passes a value of the wrong type or format, he changes the schema and the examples. He gives the format in the parameter's own description inside `input_schema` and adds `input_examples`, such as `{"date": "2026-10-09"}`. Each example must be valid against `input_schema`, or the API returns a 400 error.